On a Monday morning, an IT administrator at a logistics firm finds that the company's Claude Desktop configuration no longer loads after an update. The firm runs a third-party (3P) deployment, and one managed URL has a login written into it, in the form `https://user:password@host…`.

That login is the cause. Claude Desktop v1.32352.0 (2026-08-17) made a breaking change for 3P deployments: managed-config URL settings began rejecting values that embed credentials. A configuration that relied on them fails to load until the credentials are removed.

The administrator first strips the `user:password@` part out of the URL. To send authentication another way, he sets `bootstrapHeaders` or `bootstrapHeadersHelper`, which authenticate the app's fetch of its bootstrap configuration through request headers. Those two keys are available only from version 1.32885.1, so machines still on 1.32352.0 need that update before they can use the replacement.